**How do I stop Claude from fetching pages on sites I haven't approved?**

Use the domain filters on the web fetch tool, which lets Claude retrieve webpages and PDFs. In the Messages API, add `allowed_domains` to the tool definition to fetch only from the listed domains, or `blocked_domains` to name domains Claude must never fetch from. The two can't be combined.

```json
{
  "type": "web_fetch_20250910",
  "name": "web_fetch",
  "allowed_domains": ["example.com", "docs.example.com"]
}
```

If you build on Claude Managed Agents instead, the field names stay the same but live in a different place: put `allowed_domains` or `blocked_domains` on the `web_fetch` entry of the agent toolset.